**Token counts went up when I tried Claude Sonnet 5 in place of Claude Sonnet 4.6. Does that mean I'm paying more?**

Not necessarily, because the price per token changed too. Anthropic saw the same pattern when it measured upgrades on its 478-problem SWE-bench Pro coding subset, with each model at shipped defaults: Claude Sonnet 5 used extra tokens per task compared with Claude Sonnet 4.6. Sonnet 5 still came out cheaper, since its lower per-token price more than offset those extra tokens. The saving came from price, not from doing less work. To check your own case, price each model's token usage at that model's rates and compare the cost per completed task.